**Which projects can't be reached when bulk-tagging?**

*I have a spreadsheet of several hundred claude.ai project IDs, collected over time by different people, and I'm about to push a `team` label to each. What should I expect to fail?*

Expect a `404` error from the Admin API project tag endpoints, which are in beta for eligible Claude Enterprise organizations, for these projects:

- Projects protected with trusted devices
- Projects that have been deleted
- Projects that belong to another organization
- Projects that claude.ai creates for one of its own features

That list isn't exhaustive, so other projects can return `404` too. Archived projects aren't a problem: their tags can be read and set normally. Classic projects and projects in the new projects experience are both supported as well.